Omar runs developer tooling for a university lab. Months ago he pointed everyone at Sonnet with a single variable and left the Opus variable unset. Having heard that the built-in primary model is an Opus model with a higher per-token price, he wonders whether the lab has been moved onto it.

His Claude Code setup on Google Cloud's Agent Platform (formerly Vertex AI) looks like this:

```bash
export ANTHROPIC_DEFAULT_SONNET_MODEL='claude-sonnet-5'
```

A deployment that steers the default with `ANTHROPIC_DEFAULT_SONNET_MODEL` and leaves `ANTHROPIC_DEFAULT_OPUS_MODEL` unset keeps its steered Sonnet model as the default, so the lab stays on Sonnet 5. One exception applies: this doesn't hold when `enforceAvailableModels` is on. That managed setting limits startup model checks and their fallback to the models in the `availableModels` list, so Omar should check whether it is enabled.